Each evening a librarian tags newsletters, marks them read and moves them out of her inbox by hand. A colleague who codes offers to automate it and wonders whether he must write the mailbox operations himself.

He doesn't, if he writes a listener in the email-agent demo from Anthropic's claude-agent-sdk-demos repository. A listener is an event-driven TypeScript script, and the `ListenerContext` given to its handler offers seven async email actions, each returning `Promise<void>`:

- `archiveEmail(emailId)`
- `starEmail(emailId)` and `unstarEmail(emailId)`
- `markAsRead(emailId)` and `markAsUnread(emailId)`
- `addLabel(emailId, label)` and `removeLabel(emailId, label)`

For `emailId`, the handler passes `email.messageId` from the `Email` object it received. Her evening routine becomes:

```typescript
export async function handler(email: Email, context: ListenerContext): Promise<void> {
  if (!email.subject.toLowerCase().includes("newsletter")) return;

  await context.addLabel(email.messageId, "newsletter");
  await context.markAsRead(email.messageId);
  await context.archiveEmail(email.messageId);
}
```